Noor works the front desk of a pediatric practice and would like Claude's help inside her web browser. A friend at another company has it, but it isn't working for her. The practice uses Claude Enterprise with HIPAA enabled.

The feature is Claude in Chrome, and it is off by default in organizations that have enabled HIPAA. An Owner can turn it on in Organization settings > Claude in Chrome, so Noor's request goes to one of the practice's Owners.

That Owner has a limit to weigh first. Claude in Chrome is available to use in Claude Enterprise, but sending data to third parties through it isn't covered under Anthropic's Business Associate Agreement (BAA). Administrators who enable the feature are responsible for ensuring that their workforce uses it in compliance with applicable legal obligations.